**Troubleshooting Defects in `quickdesign` Output**

The `quickdesign` CLI lets a Claude session generate media from Bash using QuickDesign's hosted Seedance 2.0 R2V/I2V, Kling, Sora 2, Nano Banana, GPT Image and video upscale models, without handling API keys, polling or storage upload. The companion skill in anthropics/claude-plugins-community traces several defects to specific mistakes.

*Symptom: the person or product drifts from the uploaded photo.*
The likely cause is a prompt that re-describes hair, makeup, wardrobe or product details that `nano-banana-2` already sees in the reference. Such prose competes with the visual anchor. Let labels such as `@Image1` carry those details, open with something like "Edit @Image1: change pose...", and close by keeping face, hair, makeup, jewelry and lighting unchanged from `@Image1`.

*Symptom: an avatar selfie looks synthetic.*
If the setting was not meant to change, a compose-style prompt probably led `nano-banana-2` to paint a new AI-look image, discarding the original's lighting, grain and lo-fi authenticity. Switch to `Take @Image1 as-is and only change ...`, `Keep every pixel of @Image1 except [region]` or `Edit @Image1: add ...`. Drop scene details the reference shows, along with regeneration triggers like "8K", "studio quality" and "photo-realistic".

*Symptom: captions show the wrong words.*
Captions that a video model such as Seedance 2.0 burns in from the prompt hallucinate, the skill says. Run `quickdesign video subtitle` after generation; its endpoint applies real speech recognition (ElevenLabs ASR) and produces accurate karaoke-style captions.

*Symptom: an expensive video was built on a bad reference.*
The Nano Banana edit went into Seedance R2V unseen. An edit costs roughly 12 credits and a video roughly 250-500, and by the skill's estimate an auto-chained wrong reference burns 50× the cost. Claude should show the edit and wait for visual approval, in auto mode as well.